**Runbook: credential upkeep for a manually provisioned MCP tunnel**

This runbook covers a Claude Platform MCP tunnel (research preview) installed by Helm without programmatic access, meaning `setup.enabled: false`. In that mode the operator maintains both Secrets by hand.

**Renewing the server certificate.** No cert-renew CronJob exists in this mode, and watching the expiry date is your job. Work inside the `mcp-tunnel/` directory kept from the install, and sign with the CA that is already there. Do not generate a new CA.

```bash
export TUNNEL_DOMAIN=YOUR_TUNNEL_DOMAIN_HERE
openssl req -new -key data/tls.key -out /tmp/server.csr \
  -subj "/CN=${TUNNEL_DOMAIN}"
openssl x509 -req -in /tmp/server.csr \
  -CA data/ca.crt -CAkey data/ca.key -CAcreateserial \
  -out data/tls.crt -days 90 -extfile data/tls.ext

kubectl -n mcp-tunnel create secret generic mcp-tunnel-cert \
  --from-file=tls.crt=data/tls.crt --from-file=tls.key=data/tls.key \
  --dry-run=client -o yaml | kubectl apply -f -
```

The proxy notices the new certificate on the Secret mount and hot-reloads it.

**Replacing the tunnel token.** This procedure does end with a restart. Click **Rotate token** on the tunnel detail page in the Claude Console, then run:

```bash
kubectl -n mcp-tunnel create secret generic mcp-tunnel-token \
  --from-literal=tunnel-token='eyJ...' --dry-run=client -o yaml | kubectl apply -f -
kubectl -n mcp-tunnel rollout restart deploy/mcp-tunnel
```

Have these commands ready before clicking, because the current token is invalidated at once. If a pod is evicted, drained from its node or killed for running out of memory before the Secret update and rollout are complete, it comes back with the old token and fails to reconnect. Where that exposure is too much, programmatic access lets the chart rotate the token atomically.